# Worked example: allowing a blocked plugin update in Claude Enterprise

Priya is an Owner of a Claude Enterprise organization. Skill and plugin security scanning, which checks new versions for signs of misuse, has blocked an update to a reporting plugin, and its author thinks the result is wrong.

**Permission.** Allowing a blocked version, or clearing a warning from one, takes an Owner, a Primary Owner, or a custom role with **Libraries** set to **Can manage**. Priya qualifies. The version's banner must also offer the option.

**Review.** She reads the plugin's files and confirms that she trusts where they came from. Her choice will affect everyone in the organization with access to the plugin, and because this update is waiting to replace an earlier version, allowing it delivers the update to those members.

**Steps.**

1. In **Organization settings**, she opens the **Inventory** tab of **Plugins & skills** (the **Plugins** page also works) and selects the plugin's row.
2. In the banner she selects **Allow this update anyway…**. For a version that isn't a waiting update, the option is **Allow anyway…**.
3. In the **Allow this version anyway?** dialog she selects **Allow anyway**.

**Result.** The banner disappears and members with access can use this version. The plugin's next version will be scanned like any other.

**Changing her mind.** A week later Priya decides to withdraw the approval. On the same page she selects **Revoke**, then **Remove allow**. The scan's verdict is back in force and the version is blocked again. The earlier version doesn't return.